`statusLine`, `claudeMd`, and `allowedMcpServers` in a computer's Claude Code managed settings keep applying for a developer signed in to an Enterprise Admin Console organization, unless the admin sets them in the console. Defining `allowedMcpServers` there, in the console's JSON or with **Allowed plugin MCP servers**, has a second effect: the computer's allow rules for MCP tools, resources, and skills stop applying too. Before Claude Code 2.1.337, sign-in drops `statusLine`, and drops `allowedMcpServers` unless the computer also sets `allowManagedMcpServersOnly`.